For her CI pipeline, Sofia wants a firm rule: if isolation cannot start, Claude's job must halt. She currently greps stderr for a warning after the commands have already run.

The Python Agent SDK can stop the run itself. With `"failIfUnavailable": True` in the sandbox settings, `query()` raises a `ResultError` when the sandbox fails its startup check. Without it, the Python default is to run commands unsandboxed with a warning on stderr. Sofia wraps the `async for` loop in a `try` block and reads the reason from the exception's `errors` list. Catching `ResultError` requires Python Agent SDK 0.2.140 or later.

```python
import asyncio
from claude_agent_sdk import query, ClaudeAgentOptions, ResultError

async def main():
    options = ClaudeAgentOptions(
        sandbox={"enabled": True, "failIfUnavailable": True}
    )
    try:
        async for message in query(prompt="Run the tests", options=options):
            print(message)
    except ResultError as e:
        print(e.errors)

asyncio.run(main())
```